**I've written ordinary latency reports for Claude API projects before. What's extra when the work was a full search across many changes on an eval?**

The measured search adds two sections to the standard latency report.

The first is "the rules written beforehand". These are the five decision rules set down early in the search, when the baseline (the current setup) is run. The section also states the budget approved and what was spent.

The second is "combinations by configurations". A combination is a set of changes switched on together, and a configuration is one mix of model, effort and thinking. This section reports what the first pass dropped, the number on which it was dropped, and what was left out.